**Q: I've worked with Zoom's API for a while and expected `whiteboard_project:write:admin` to unlock more endpoints than `whiteboard_project:write`. What extra ones does it add?**

None are listed. In the classic OAuth scopes reference of the partner-built Zoom plugin for Claude (anthropics/knowledge-work-plugins repository), the two scopes cover an identical set of five APIs:

- Create a new project
- Update project basic information
- Delete a project
- Move whiteboards to a project
- Remove whiteboards from a project

The difference lies in the descriptions. `whiteboard_project:write` is for viewing and managing the user's project information, whereas `whiteboard_project:write:admin` is for viewing and managing the account's project information.